"Roll up all our USDC," a treasury manager tells Claude, expecting one setting to cover it. A TRES Finance rollup rule, which merges repetitive sub-transactions into one entry per interval, targets one asset key, while users tend to think in asset classes such as USDC that can span many keys. The tres-rollup-rules skill in the TRES Finance plugin for Claude Code calls its answer the asset-class bridge. When the user scopes by class, Claude may first group by `asset__asset_class__symbol` to prioritize. It must then expand each promising class into its concrete asset keys, which the main discovery query already returns, and propose one rule per (wallet, assetKey, platform, direction). The report surfaces the sibling keys on the same wallet, so the manager sees which USDC variants each rule does and does not cover.